# The AWS Serverless Plugin: An Overview

AWS Serverless is a plugin listed in the Claude plugin marketplace at claude.com/marketplace/plugins/aws-serverless. The listing summarizes it in one sentence: "Design, build, deploy, test, and debug serverless applications with AWS Serverless services." All of that work is meant to happen directly from the developer's editor.

The plugin adds two kinds of capability. One is knowledge. According to the listing, it equips Claude with deep knowledge of four AWS services: AWS Lambda, API Gateway, EventBridge and Step Functions. The other is a connection. The plugin includes an MCP server, which is the component that enables direct interaction with the user's own AWS serverless resources.

Four areas of project work are named as supported. A new project can be scaffolded, meaning that its starting structure is set up, with SAM CLI or CDK. The plugin helps with event-driven architecture design. It supports multi-environment deployments, and it supports setting up a CI/CD pipeline.

The plugin also includes three specialized skills, each devoted to one part of serverless work on AWS:

1. The core AWS Lambda skill.
2. The AWS Serverless Deployment skill.
3. The AWS Lambda Durable Functions skill.

Put together, the AWS Serverless plugin consists of knowledge of Lambda, API Gateway, EventBridge and Step Functions, an MCP server that reaches the user's AWS serverless resources, and three skills. Its stated scope runs from the design of an application through building, deployment and testing to debugging.